The Claude Partner Network reseller program lets partners resell Claude on Amazon Bedrock. Anthropic describes this feature as unified architecture: partners can build with the architecture that works best for them, and they can allow customers to use their committed cloud spend. The program launched with nine initial partners in Japan and Korea.